If Claude is asked to state which article backs an answer, the articles need something short to be called by. A number and a heading serve that purpose. In Anthropic's IT support example, Claude joined the two with a colon, writing `<kb_entry>2: Connect to VPN</kb_entry>` for a remote access question and `<kb_entry>1: Reset Active Directory password</kb_entry>` for a forgotten password. Those labels were available because every knowledge base entry in the prompt included `<id>` and `<title>` tags alongside its `<content>`.